`skills/rest-api/references/commerce.md` is the Zoom Commerce API reference file in the partner-built Zoom plugin, which lives in the GitHub repository anthropics/knowledge-work-plugins. The file describes itself as the "authoritative endpoint inventory for Commerce." It mirrors the official Zoom API Hub OpenAPI document for that product area, published at https://developers.zoom.us/api-hub/commerce/methods/endpoints.json. The HTTP methods and paths it lists are generated from the `paths` object of that document.